**When a new email comes in, is it saved first or do the listeners run first?**

Saving comes first. In the email-agent demo (anthropics/claude-agent-sdk-demos, TypeScript), listeners are scripts that react to events such as new mail, and the listeners design drives them from `EmailSyncService.syncEmails()`. That method fetches new emails and handles them one at a time, storing each in the database and then firing the `email_received` event:

```typescript
async syncEmails() {
  const newEmails = await this.fetchNewEmails();

  for (const email of newEmails) {
    await this.storeEmail(email);
    await this.listenersManager.checkEvent("email_received", email);
  }
}
```

`checkEvent` runs every loaded listener whose configured event matches. Each handler gets the email and a context object, and calls context methods such as `notify` or `starEmail` as needed. If one handler throws, the error is logged and the other listeners still run.